Log volume at a podcast network's screening server keeps climbing because long passages from uploaded scripts arrive along with staff prompts to Claude. The developer left **Send file content** off and wants the passages gone too.

In Inference hooks for Claude Enterprise, that text comes in prompt frames, which can hold text extracted from a file that the AI security server allowed. Stopping it takes turning off **Check prompts and tool calls**, which is on by default.

The cost is coverage. With the switch off, the server also gets no members' prompts, no tool calls, and no text that an app puts in a message, so it checks none of those. File checks (beta) are controlled separately by **Check files**. Organizations on a HIPAA-ready Enterprise plan, and a few other organization types, can't turn off **Check prompts and tool calls**.